Plants running Infor M3 get no standard cost per part from their ERP connector in the Claude for Manufacturing plugin, although the ERP is the listed source for that input. The fallback is the cost read order in the plant profile, which the plugin finds through the plant setup. The skill that follows this rule is `daily-production-report`, which produces the morning production report and prices scrap and downtime in dollars.